When Claude has access to only some of an MCP server's tools in a Claude Code cloud session, the tool count shows the gap. Ten unusable tools out of thirteen appear as `3 of 13 tools available`. A tool on a Model Context Protocol server can drop out because its full name is over 128 characters, because a deny rule covers it or its entire server, or because the server offers it only to its own interface. That list isn't complete, so a different cause is possible.